Finance asks why a plumbing-dispatch assistant logs hundreds of "mismatch" lines on days when its fallback Claude model takes over, and whether the company pays for them. An engineer starts hunting for a bug in the history code.

Two checks share the response under preserved thinking. The model check asks whether the current model reads `thinking` blocks from the model that produced them; a block it cannot read is dropped, not rejected. Its `model_binding_mismatch` entries after a switch are expected and unbilled. The prefix check asks whether the conversation before a block is unchanged, and a model switch by itself never fails it. Only its `prefix_binding_mismatch` entries are a finding about the harness.

Split the log by entry name and investigate the prefix ones alone. The response includes `input_transformations` only with the `thinking-binding-controls-2026-08-01` beta; without it, drops are silent.